Sign in with Claude is for account creation and login only. Anthropic states that signing in with Claude doesn't include Claude credits, and it doesn't include usage from a Claude plan either. The company set out this limit on December 16, 2026, when it announced the beta that lets users sign up for or sign in to supported plugins with their Claude account.